**`IReadOnlyList<BetaContentBlock>`: the type of a beta reply's content**

`IReadOnlyList<BetaContentBlock>` is the declared type of `BetaMessage.Content` in the Anthropic C# SDK, where `BetaMessage` is the result of `client.Beta.Messages.Create` on the Claude API. Each element is a discriminated union, a single type that holds one of a fixed set of variants, and this one has 18. A `TryPick*` method tests an element for one variant and hands back the concrete block through an `out` variable.

```csharp
foreach (BetaContentBlock block in resp.Content)
{
    if (block.TryPickCompaction(out BetaCompactionBlock? compaction))
    {
        // compaction is the concrete block
    }
}
```